Anyone looking for the allowed issue types, priorities, sprint states or column categories in the Canopy project management app is sent to one file, `common.ts`, where `IssueType`, `Priority`, `SprintStatus` and `StatusCategory` are defined. The full shapes of issues, sprints, boards and comments are Zod schemas in their own files, `issue.ts`, `sprint.ts`, `board.ts` and `comment.ts`, under `shared/src/schemas/`. This layout comes from prompts/canopy/BUILD_PLAN.md in anthropics/riv2025-long-horizon-coding-agent-demo, a GitHub repository that Anthropic has archived.